# Pull request description: add the AWS targets to our Go summarizer

**Summary.** The summarizer calls Claude through the Anthropic Go SDK. This change lets it run against three AWS targets, selected at deploy time. Two SDK packages are involved, and reviewers should read them as separate things: `bedrock` serves Amazon Bedrock, and `aws` serves Claude Platform on AWS.

**Imports**

```go
import (
	anthropicaws "github.com/anthropics/anthropic-sdk-go/v2/aws"
	"github.com/anthropics/anthropic-sdk-go/v2/bedrock"
	"github.com/aws/aws-sdk-go-v2/aws"
)
```

The file already imported `github.com/aws/aws-sdk-go-v2/aws`. Anthropic's package for Claude Platform on AWS ends in `aws` too, so the two names would collide. The `anthropicaws` alias on the first line resolves that.

**Target 1: Amazon Bedrock, `bedrock-mantle` endpoint.** The client comes from `bedrock.NewMantleClient`. Streaming on this client happens over SSE (server-sent events).

**Target 2: Amazon Bedrock, `bedrock-runtime` endpoint.** This endpoint exposes the `InvokeModel` API, and `bedrock.NewMantleClient` is not the tool for it. The package has two functions for it, `bedrock.WithLoadDefaultConfig(ctx)` and `bedrock.WithConfig(cfg)`. The change uses the first one.

**Target 3: Claude Platform on AWS.** The client is constructed with `anthropicaws.NewClient(ctx, cfg)`, where `cfg` is an `anthropicaws.ClientConfig`. It takes a workspace ID, which can be given as `WorkspaceID` on the config or through `ANTHROPIC_AWS_WORKSPACE_ID`. Our deployment sets the environment variable.

**Risk.** The client for target 3 is in beta.

**Out of scope.** A follow-up may add Claude Models on Google Cloud (Anthropic managed). Its client is also in beta and has a matching shape: `googlecloud.NewClient(ctx, cfg)` with a `googlecloud.ClientConfig`, and a workspace ID from `WorkspaceID` or `ANTHROPIC_GOOGLE_CLOUD_WORKSPACE_ID`.